**Do I have to hand-write the allow/ask/deny branching for custom tools in Claude Managed Agents, or does an SDK do it?**

Recent SDKs can do it. The tool runners in Python SDK 2.16.0, TypeScript SDK 1.16.0 and Go SDK 2.17.0, plus later versions of each, act on the `evaluated_permission` outcome of every custom tool call for you in the Managed Agents beta. Environment workers in those same versions do as well. Check which version you have installed, because older tool runners and environment workers can run denied calls; update to the latest SDK before setting a `permission_policy` on a custom tool. One job stays with your application: sending the confirmation for a call that evaluated to `ask`.